**Q: Strange one. I added a bearer token to our Claude Desktop on 3P configuration for Amazon Bedrock, but a named profile is still in there too. Which one does the app use?**

A: The named profile wins. When more than one credential is configured, Claude Desktop on 3P uses the first one present in this order:

1. Identity provider sign-in (`inferenceIdpOidc`)
2. In-app AWS sign-in (`inferenceBedrockSso*`)
3. Named profile (`inferenceBedrockProfile`)
4. Credential helper (`inferenceCredentialHelper`)
5. Bearer token (`inferenceBedrockBearerToken`)

The bearer token comes last, so any other configured credential is used ahead of it. To remove the ambiguity, set `inferenceCredentialKind` explicitly.